Partway through labeling wallets, a DAO treasurer realized that she had named one incorrectly. Instead of editing the row, she added the address again at the bottom with the right name, this time pasted in lowercase. Now she needs to know which name will end up in TRES Finance.

The later one wins. The `tres-import-contacts` skill, which ships in the TRES Finance plugin for Claude Code, deduplicates rows by address and compares addresses case-insensitively, so her two spellings count as one address. When an address appears multiple times, the skill keeps the last occurrence, on the assumption that the user likely corrected it. The earlier row is not dropped silently: Claude is told to warn about duplicates and to include any it found in the report shown before the import.